A university's course-catalog team exports `ANTHROPIC_BASE_URL` in every shell so that Claude API calls go through the campus gateway. One developer has just logged in to an existing `ant` CLI profile named `admin`, whose token carries the privileged `org:admin` scope for organization-administration endpoints.

When `ANTHROPIC_BASE_URL` names a proxy or gateway, a privileged token should be kept from reaching it. There are two routes to close.

The first is the environment variable. Each command on that profile starts with `env -u ANTHROPIC_BASE_URL`, which runs the command without the variable. The second is the profile's own config: an existing profile keeps the base URL of its first login, so the developer also resets that value after logging in.

```sh
env -u ANTHROPIC_BASE_URL ant profile set base_url https://api.anthropic.com --profile admin
env -u ANTHROPIC_BASE_URL ant --profile admin models list
```